**Worked example: cache duration for a reviewed agent on Claude Opus 5.5**

A team runs an agent on Claude Opus 5.5 through the Claude API with prompt caching, and a person sometimes pauses before replying. The default 5-minute cache is written at 1.25x the input price and the 1-hour cache at 2x. A miss on either bills the whole cached prefix at the write price.

*Count the gaps.* Suppose 2 of every 20 gaps between requests exceed 5 minutes, and the longest is 20 minutes.

*Compare with the break-even.* The 1-hour cache breaks even at about 1 paused turn in 30 on Claude Opus 5.5 and Claude Sonnet 5.5, so 1 in 10 is well past it. In Anthropic's test on Claude Sonnet 5.5, the two durations cost about the same at 1 in 20, and the 5-minute setting cost 54% more at 1 in 10.

*Check the model-specific rule.* Both models have a cheaper option when just 1 or 2 gaps in 20 fall between 5 minutes and an hour and none exceeds about half an hour: keep-alive requests, extra calls that refresh the 5-minute cache. At default effort they cost 8% to 13% less than the 1-hour duration on Claude Opus 5.5. The team picks keep-alive.

*If the traffic changes.* Should the person pause over 5 minutes before every turn, rarely beyond an hour, the 1-hour duration wins. Keep-alive cost a few percent more at 6-minute pauses and over 50% more at 45 minutes.

*Apply a change to new conversations.* In Anthropic's test, the first 1-hour turn added to a conversation cached at 5 minutes wrote the whole prompt again, once. At 100,000 tokens on Claude Opus 5.5 that cost $0.80 USD, against $0.02 USD of input for a turn that read the cache.